Dispatching a new background session and entering its full conversation right away, with one keystroke in Claude Code's agent view (`claude agents`), moved to `Ctrl+Enter` in v2.1.248. That shortcut applied to terminals whose `?` overlay shows `ctrl+enter to start and open`. The key that did this job before the release, `Shift+Enter`, was reassigned to add a line break in the dispatch input, as it does in the main prompt. Agent view is in research preview, so its keyboard shortcuts may evolve.